# Decision Guide: Opaque Tokens in a C# MCP Server

A Model Context Protocol (MCP) server written in C# on ASP.NET Core can validate JWT access tokens with `AddJwtBearer`. If the authorization server issues opaque tokens, work through these questions.

**Does the authorization server have an ASP.NET Core library?**
If so, use it in place of `AddJwtBearer`. This follows the general rule for MCP servers in any language: prefer the authorization server's SDK or validation API when one exists.

**If there is no library, does it support token introspection?**
Look for `introspection_endpoint` in its metadata, which is where an authorization server that supports RFC 7662 lists the endpoint. If it does, use `AddOAuth2Introspection` from the `Duende.AspNetCore.Authentication.OAuth2Introspection` package.

**What does the Duende handler leave to you?**

| Handler behavior | What to add |
| - | - |
| It doesn't validate `aud`, the token's audience. | Check `aud` in the `OnTokenValidated` event. |
| It answers `401` for an introspection failure, the same as for an inactive token. | In `OnAuthenticationFailed`, check `context.Error` and throw unless the token is inactive, so the client gets a `500`. |
| It has no `OnChallenge` or `OnForbidden` event, and its `401` carries no `WWW-Authenticate` header. | Write the `401` and `403` challenges somewhere else, such as an `IAuthorizationMiddlewareResultHandler`. |

**Why does the second row matter?**
An MCP client that receives a `401` signs the user in again. When the introspection endpoint can't be reached or returns an error, the right answer to the client is a `5xx`. The same holds when the endpoint returns `401`, since that response means the authorization server refused the MCP server's credentials.